**When Litera compares documents in Claude, does it catch edits buried in tables and footnotes too, or just the main text? I've been assuming it covers those.**

That assumption matches what Litera says. Its Claude marketplace listing states that the comparison engine "detects every change in text, tables, headers, footnotes, and more." Litera describes the engine as rules-based and says it was refined over 30 years of legal comparison. These are the vendor's own claims about coverage. In use, you upload two or more versions of a document, ask Claude to compare them, and receive a redline showing the changes along with a link to review it in the Litera viewer.